# Which method do I call? A quick guide to batch operations in the Claude PHP SDK

Running a message batch, meaning several Claude message requests handled as a group, involves three methods on `$client->messages->batches`. Pick by what the program needs at that moment.

**"I have many requests to send."** Call `create()` once and list them all in `requests:`.

```php
$batch = $client->messages->batches->create(requests: [
    ['customID' => 'req-1', 'params' => [...]],
    ['customID' => 'req-2', 'params' => [...]],
]);
```

**"I need to know whether it's done."** Call `retrieve()` with the batch ID and look at `processingStatus`. Repeat until the value is `'ended'`, then stop polling.

```php
$current = $client->messages->batches->retrieve($batch->id);
$done = $current->processingStatus === 'ended';
```

**"I want the results."** Call `resultsStream()` with the same ID and iterate over it. The shorter name `results()` is a tempting guess, but the PHP SDK defines no such method and offers no other way to read batch results.

```php
foreach ($client->messages->batches->resultsStream($batch->id) as $entry) {
    // handle $entry
}
```

**"My batch depends on a beta feature."** Insert `->beta` into the path and keep the same names. In the beta namespace, the submitting call and the results call each accept `betas:`. Below, `$requests` is a request list like the one above and `$betas` holds the value for that argument.

```php
$batch = $client->beta->messages->batches->create(requests: $requests, betas: $betas);

foreach ($client->beta->messages->batches->resultsStream($batch->id, betas: $betas) as $entry) {
    // handle $entry
}
```

Because the beta names mirror the standard ones, `results()` is missing there as well.